**Vim editor mode in Claude Code**

Vim editor mode gives the Claude Code prompt input vim-style editing, with NORMAL, INSERT and VISUAL modes. You can enable it inside a session by running `/config` and choosing Editor mode. The same choice can be written in your user settings file, `~/.claude/settings.json`:

```json
{
  "editorMode": "vim"
}
```